**Q: My MCP client dropped offline for a few minutes. Will the resource-updated and list-changed notifications from that window show up when it reconnects?**

They won't. SEP-3415 (created 2026-10-05), the proposal for the Model Context Protocol Events extension, notes that existing MCP notifications are delivered only while a `subscriptions/listen` stream is open, so a client that isn't connected receives nothing. They also lack a cursor, a marker to resume from, which means they can't be resumed. Whatever happened during the gap is lost, and your client has no way to tell that it missed anything. The Events extension (protocol revision `2026-07-28` and later) adds a cursor for resuming, although replay there is optional per event type.